**`thread.post()` and markdown in the Chat SDK × Managed Agents quickstart**

`thread.post()` is the Chat SDK call that the quickstart's server uses to send a reply into a conversation, and it accepts standard markdown. What happens next depends on the chat surface. On Slack or WhatsApp, Vercel's Chat SDK translates the markdown into that platform's own markup. On the web adapter, which this quickstart uses, the text passes through unchanged, and the browser page in `web/app.tsx` renders it with `react-markdown`.